**What a successful first run looks like**

*Just ran the Fibonacci example for Claude Managed Agents and saw bash used twice. Did something retry?*

That matches the expected run. The beta quickstart sends a `claude-opus-5-6` agent one user message asking for a Python script that saves the first 20 Fibonacci numbers to `fibonacci.txt`. The agent writes the script, runs it in the sandbox, and verifies the output file. Printing agent text and tool names from the event stream gives output similar to this:

```text
I'll create a Python script that generates the first 20 Fibonacci numbers and saves them to a file.
[Using tool: write]
[Using tool: bash]
The script ran successfully. Let me verify the output file.
[Using tool: bash]
fibonacci.txt contains the first 20 Fibonacci numbers (0 through 4181).

Agent finished.
```

The second `bash` use is the verification step.